Kofi, who writes backend code for a travel agency, pictures Claude composing a full itinerary in one stroke and then handing it over. When a long answer ends partway through, he assumes the rest was written somewhere and goes looking for it. Text generation by Claude on Google Cloud's Vertex AI is iterative. Claude selects a word from the next-word probabilities, adds it to the sequence, and repeats the entire process for the following word. After each generated token (a word, part of a word, space, or symbol), it checks whether to continue. If it has hit the max tokens limit in Kofi's request, generation stops at that point. He can read the stop reason in the response from Vertex to learn why the model stopped.